**My wrapper around `claude -p` looks frozen whenever an API call fails. Can I show users that Claude Code is retrying?**

Yes. When an API request fails with a retryable error, Claude Code emits a `system/api_retry` event in the `stream-json` output before it retries. Recognize it by `type` equal to `"system"` and `subtype` equal to `"api_retry"`, and use it to show retry progress in your own interface.

One exception applies on v2.1.246 or later. When a `401` or `403` rejects an `apiKeyHelper` credential, Claude Code makes the first two retries quietly, with no event. It emits the event as usual from the third consecutive retry onward. The quiet retries still count toward the event's `attempt` field, so in that case the first event you see won't show `attempt` as 1.